One line of Python is enough to see, at runtime, which release of Anthropic's client library a script is using to reach the Claude API. Place it in the script and run the script in its usual environment:

```python
import anthropic

print(anthropic.__version__)
```

The number that appears also hints at the Claude API version behind the requests, because the major version decides it. That running version of the Anthropic Python SDK is stored in `anthropic.__version__`.